**Porting a Managed Agents client from Python to Java. Where did the field go that says whether a tool call was allowed?**

It's still there under a different casing. In Claude Managed Agents (beta), the permission outcome of a tool call (`allow`, `ask` or `deny`) is carried by `evaluated_permission`. The SDKs adapt the name to each language's conventions:

| Language | Spelling |
| --- | --- |
| Java, PHP | `evaluatedPermission` |
| C#, Go | `EvaluatedPermission` |

In your Java code, look for `evaluatedPermission`. The raw event JSON uses the snake_case form, as in `"evaluated_permission": "ask"`. Whatever the spelling, check this value on every custom tool call before your application runs it.